**Q: Does Anthropic have any training aimed at researchers? How long does it take, and do I get a certificate?**

Yes, Claude Academy has a course called AI Fluency for Scientists, which is currently in beta. It is a structured program that teaches you how to approach your work in an AI-fluent way. The course runs to 40 lessons and takes about 3 hours in total. As for a credential, AI Fluency for Scientists gives no completion badge, so finishing all 40 lessons won't earn you one. What you leave with is practical: a workspace where Claude knows your research, an agent that reports on new papers weekly, and a benchmark for testing new models.